`stop_reason: "pause_turn"` is a value the Claude API can return on a response when a request uses server-side tools, meaning tools that run on Anthropic's infrastructure, such as code execution and web search. For these tools the API runs its own sampling loop on the server. That loop has an iteration limit, and `pause_turn` reports that the limit was reached. The turn can be continued with another request.